**Q: I wrap every Claude API call in try/except and have automatic retries on. That covers declined requests too, right?**

It doesn't. When a safety classifier (a check that runs on requests and responses) declines a request, the Claude API still answers with HTTP status 200. Nothing fails at the HTTP level, so your error handler never fires and automatic retries never start. The response simply arrives with no answer or a partial one.

Detecting this refusal is your app's job. Inspect the stop reason on each successful response, as in this Python SDK check:

```python
if response.stop_reason == "refusal":
    print("This request was declined.")
```

Here `response` is the result of `client.messages.create(...)`. Because error rates leave refusals out, count them separately in your logs.